An IT generalist has created an ECDSA key because Claude Desktop showed `Add a newer SSH key on <host>` for his old DSA key. His servers don't have the new key yet.

For each Linux or macOS server that he reaches with the DSA key, he runs this command on his computer, in PowerShell if the computer runs Windows:

```powershell
cat ~/.ssh/id_ecdsa.pub | ssh -o PubkeyAcceptedKeyTypes=+ssh-dss <host> "(echo; cat) >> .ssh/authorized_keys"
```

He replaces `<host>` with the **SSH host** value from the connection's settings in Desktop. If the connection has an **SSH port** value, he adds `-p <port>` before the host.

On a Windows server, he adds the line in `id_ecdsa.pub` to the account's `authorized_keys` file instead. He leaves the DSA key where it is, including in the SSH agent, which may have his only copy.